Claude models older than 4.6 get thinking through an explicit token budget. The number cannot be below 1024, and it has to stay strictly under the request's `MaxTokens`, so a budget equal to `MaxTokens` is not valid. With `MaxTokens` at 16000, a budget of 8000 fits. The Anthropic C# SDK carries this number in the `BudgetTokens` property of `ThinkingConfigEnabled`, set inside `MessageCreateParams`:

```csharp
MaxTokens = 16000,
Thinking = new ThinkingConfigEnabled { BudgetTokens = 8000 },
```